**Claude apps gateway: what it is**

Claude apps gateway is a self-hosted service that an organization places between its developers' Claude Code clients and its model provider. Through it, Claude Code can run on Amazon Bedrock, Claude Platform on AWS, Google Cloud, or Microsoft Foundry. The gateway adds single sign-on (SSO) against the corporate identity provider, model access controlled per group, and usage telemetry sent in OpenTelemetry Protocol (OTLP) format to the organization's own observability stack.